**Where do PR Steward setup messages show up?**

*New to this! I'm helping get PR Steward going for our team's GitHub pull requests, and a colleague said it displayed some setup message. Where should I be looking?*

Open the **Claude Ship** page at https://claude.ai/admin-settings/claude-ship. The messages that you can see while setting up PR Steward appear there. They cover things such as a GitHub connector that isn't enabled, a GitHub account that "cannot push to that repository", billing setup that's temporarily unavailable, PR Steward not being available for your organization, and PR Steward being on without watching any repositories yet. Those are separate from the comments PR Steward posts on a pull request when it can't start, stops, or pauses.